Model version decides which geographic options exist on Claude Models on Google Cloud (Google managed). With Claude Sonnet 4.6 or an earlier model, a regional endpoint is on offer. From Claude Opus 4.5, Claude Sonnet 4.5, and Claude Haiku 4.5 onward, there is a global endpoint, and traffic can also be routed dynamically inside one geographic area through what is called a multi-region endpoint. Picking either non-global type, regional or multi-region, raises the price 10 percent above the global endpoint rate.